Message Batches API retention lasts up to 29 days and applies to both sides of the exchange: the Claude Messages requests that were submitted and the responses that were generated. The count begins at batch creation, recorded in the batch's `created_at` time, and not when processing finishes at `ended_at`. After 29 days the results can no longer be downloaded. A processed batch can also be removed earlier with `DELETE /v1/messages/batches/{batch_id}`.